**`repository_renamed` and `repository_not_available`**

These errors come from the Claude Tag API (beta, Claude Enterprise only) when a Bundle repository list holds a former GitHub name. `repository_renamed` arrives with status `400` for a renamed repository, and it can also appear for a repository transferred to another connected GitHub organization. `repository_not_available` is returned for the former `owner/*` entry of a renamed GitHub organization. Exceptions exist if something else has taken the name, and a former name accepted that way can grant access to a different repository.